**Only twenty API keys in the first response**

An organization with 300 active API keys that requests Claude usage grouped by key over raw HTTP sees 20 rows on the first page unless it asks for more. Pages of up to 1,000 rows are allowed, and their number grows with the combinations that have data. The legacy Usage and Cost API sized pages in time buckets, but the Usage and Cost Analytics API (beta) sizes them in rows through `limit`. The SDK and the `ant` CLI fetch remaining pages automatically.